A reviewer at an education nonprofit is checking transcripts of lesson requests and needs a yardstick for how each delivery should end. Some endings might ramble, and others might stop without a question.

Step 5c of Anthropic's `k12-lesson-plan-creation` skill sets the pattern for every output turn: exactly one closing message that does three things in a fixed order. First comes a bolded offer to print a paper version of classroom equipment, which applies only when the lesson's Materials list names equipment the classroom has that paper can stand in for. Second is a question about whether the teacher is satisfied with every artifact produced or wants changes. Third are 3–4 specific iteration options, customized to the subject and topic. The reviewer can mark a transcript as off pattern if it splits these across messages, reorders them or omits the question.